Before sending a response schema to Claude, check the request's model ID. The 4.x IDs that qualify are `claude-haiku-4-5-20251001`, `claude-opus-4-5-20251101`, `claude-sonnet-4-6`, `claude-opus-4-6`, `claude-opus-4-7` and `claude-opus-4-8`. The other qualifying IDs are `claude-haiku-5-5`, `claude-sonnet-5`, `claude-sonnet-5-5`, `claude-sonnet-5-6`, `claude-opus-5`, `claude-opus-5-5`, `claude-opus-5-6`, `claude-mythos-preview`, `claude-mythos-5`, `claude-fable-5`, `claude-mythos-5-1`, `claude-fable-5-1`, `claude-mythos-5-2` and `claude-fable-5-2`. Separate guidance covers Claude 5.5 and earlier models. All twenty support the Claude Platform feature named structured outputs.